**Setup recommendations and Claude's first turn in a project**

**Setup recommendations** are repositories to add and scheduled tasks to create, which Claude may post on your first Claude Code project (public beta). Claude takes a turn of its own as soon as that project is created, unless you send a message first, and the turn uses your plan. Every recommended item is on by default. Turn off the ones you don't want and click **Update setup** to add the rest, or ignore them and describe work yourself. In the same turn Claude may start one thread that explores the repository and proposes next steps, if the project has a repository it can read.